**Our organization was out of Access Transparency for a while and then enrolled again. Events from the gap have no log index. Will `axt-verify` complain?**

It lists them as Not logged, meaning they were served without `transparency_log_leaf_index`, and it does not fail the run on them. That is expected here. An event lacks the index only while the organization is not enrolled, or when it was recorded before your transparency log (in beta) was created.

The catch is that unexpected index-less events are treated the same way, so exit status `0` does not clear them. Read the not-logged list in the summary or `--json` output and look for any event dated after the log's creation that falls inside an enrolled period.